**Following host, manager and name changes in a Zoom Video SDK session**

A Linux bot can log who became host, whose manager status changed and who was renamed. In the Zoom plugin's session-join example, every such handler first checks that `pUser` is not null and then prints `getUserName()`; the manager handler also reports `isManager()`. Only the host handler receives an `IZoomVideoSDKUserHelper*` as well. The callbacks are `onUserHostChanged`, `onUserManagerChanged` and `onUserNameChanged`.

```cpp
void BotDelegate::onUserHostChanged(IZoomVideoSDKUserHelper* pUserHelper,
                                   IZoomVideoSDKUser* pUser) {
    if (pUser) {
        printf("[EVENT] Host changed to: %s\n", pUser->getUserName());
    }
}

void BotDelegate::onUserNameChanged(IZoomVideoSDKUser* pUser) {
    if (pUser) {
        printf("[EVENT] User name changed to: %s\n", pUser->getUserName());
    }
}
```